**Briefing: The Instrumentl Integration for Claude**

Instrumentl is an integration for nonprofits that appears in the Claude marketplace, at claude.com/marketplace/plugins/instrumentl. Its subject is grants, and the tagline under its name reads "Find, evaluate, and manage your grants."

**What the listing claims.** The description opens by calling the product an "Instrumentl integration for nonprofits." It then invites users to "make Instrumentl a native part of your AI workflow," and it characterizes the integration as "an intelligent partner that helps you find, win, and manage grants faster, directly in Claude." These phrases are the listing's own description of the product. The tagline and the description use slightly different verbs: both mention finding and managing grants, while the tagline adds evaluating them and the description adds winning them.

**What it provides.** Under the heading "Tools," the Instrumentl listing names six items:

- `get_current_account`
- `get_grant`
- `get_match`
- `list_grants`
- `list_project_matches`
- `list_projects`

Three of the six names begin with `get_` and three begin with `list_`. Four nouns run through the names: account, grant, match and project.

**How it is added.** The Instrumentl marketplace page carries an "Add to Claude" link, which opens in a new tab.